**Q: I just started using Claude at work, and my admin says they turned on something called auto-connect. Does that mean I won't have to log in to each app through Claude? What will I actually see?**

You have it right, provided two things hold. Your admin must have turned on Claude auto-connect for that supported app, and you must already have an account in the app under an email address that matches. When both are true, Claude connects you the first time you use the app. No sign-in screen appears, and you aren't asked to click through a consent step. The match is made by email, so the feature applies to members whose account in the connected app lines up that way.